A warehouse app has Claude turn staff messages into restocking orders that follow a fixed schema, then runs tools to place them. The developer wrote a repair function that patches malformed output and passes it along anyway.

The Claude API flags this case directly. When a response's `stop_reason`, the field saying why generation stopped, is `schema_enforcement_failed`, the output never matched the developer's schema. The right handling is to discard that output and run no tools from it, so the repair function should not be applied. In the Python SDK, the check goes before any code that parses the result or executes a tool:

```python
def usable(response):
    if response.stop_reason == "schema_enforcement_failed":
        return False  # discard output, run no tools
    return True
```

When `usable` returns `False`, the warehouse app places no order from that response.